**Using Claude Code as a pipeable shell command**

Some jobs cannot run as a cloud scheduled task on Anthropic's infrastructure because they depend on your environment or need your own logic around the run. For those, Claude Code can behave like an ordinary shell tool: it takes input from standard in, sends results to standard out, shows no interactive UI and runs once.

```bash
claude -p "summarize the changes in this diff"
```

The `-p` in that command abbreviates `--print`, and this way of running Claude Code is known as headless mode, or by its newer name, non-interactive mode.